A logistics company has a route-summary worker written in Python that signs in to the Claude API with an AWS-issued identity token. Other teams are porting it to their own languages and cannot find the Python setting by name.

The worker uses Workload Identity Federation, where an identity token is exchanged for Claude API access. Each Anthropic SDK has an option that supplies that identity token, and the name differs by language:

| SDK language | Option |
|---|---|
| Python | `identity_token_provider` |
| TypeScript | `identityTokenProvider` |
| PHP | `identityProvider` |
| C# | `IdentityTokenProvider` |
| Go | `option.WithFederationTokenProvider()` |
| Java | `IdentityTokenConfig` |
| Rust | `.identity_token()` |

On AWS, the token passed through this option comes from STS `GetWebIdentityToken`, called with the audience `https://api.anthropic.com`. Where the option accepts a token provider, the SDK repeats the STS call on every refresh.